When only the prompts, skills and tool descriptions of a Claude API project need review, the fitting `/claude-api` subcommand is `prompt-audit`. When the goal is to lower spend across the entire project, including caching, batching and model choice, the subcommand to pick is `cost-optimize`. Choosing the broader one does not skip the prompt review, since its input-hygiene lever includes that audit as one part.